**Image resizing and tool search feel like micro-optimizations. How many cents are we really talking about on an agent run?**

About 15 cents on a short run and 29 cents on a long one, in Anthropic's triage-agent measurement on Claude Sonnet 5 (August 19, 2026, mean of three runs at list prices). Those two techniques together are called input trimming. With prompt caching alone, the 20-issue triage job cost $0.57 USD per run, and adding input trimming brought it to $0.42 USD, a 26% cut. The long variant of the job went from $1.38 USD to $1.09 USD, a 21% cut. Both reductions came on top of caching, so they were savings that caching had not already captured. The figures describe that triage workload and model.